**One place to check retirement timing for all Claude models?**

*We run several Claude models in production, Claude Opus 5 among them, and I plan our upgrades. Visiting each model's page to see how long it will be around is tedious. Is there a consolidated view?*

Yes, it is the "Model deprecations" page on Claude Platform, at https://platform.claude.com/docs/en/about-claude/model-deprecations. It covers every Claude model and gives each one's lifecycle status along with its retirement commitments.

As an example of those two kinds of information, Claude Opus 5 has the status Active (legacy), and its retirement is set for not sooner than July 24, 2027. Claude Opus 5 remains available, though Anthropic suggests considering a migration to Claude Opus 5.6, the current Opus model.